"Building Effective AI Agents," Anthropic's guide, makes an argument about why coordinating several agents matters. It holds that intelligence reaches a threshold where "multi-agent systems become a vital way to scale performance," and the reason it gives is that "groups of agents can accomplish far more" than individuals. The guide compares this to how human organizations work.